**The read-only parent directory and `read_only` mounts**

`/mnt/memory/` is itself mounted read-only in a Claude Managed Agents sandbox. Beneath it, each attached memory store (beta, text documents kept across sessions) has its own directory, known as its mount path. A write aimed anywhere under `/mnt/memory/` but outside those mount paths fails. Inside a mount path, the store's `access` mode decides: a store attached as `read_only` rejects writes, and the filesystem enforces that rule. Amazon Bedrock works differently, exposing stores through memory tools rather than mounts.